**I kicked off a workflow in Claude Code and my prompt came straight back. Where did it go, and how do I kill it if I need to?**

It is still going. A dynamic workflow, which is a JavaScript script that orchestrates many subagents, runs in the background so that your Claude Code session stays responsive while the agents work. To find it, run this at any time:

```text
/workflows
```

The command lists both running and completed workflows, and selecting one opens its progress view. If the session has only a single run, there is no list, because `/workflows` opens that run directly. To stop a running workflow from the list, you don't have to open it first: select it and press `x`.